Auto, the Claude Enterprise model router, has no single effect on cost. According to Anthropic, the impact depends on an organization's mix of work and on the models it uses today. Organizations with more complex work may see more Opus usage, while those with simpler work may see more Sonnet and Haiku. At its December 14, 2026 launch, Auto chose among Claude Haiku 5.5, Sonnet 5.5, and Opus 5.5.